`claude-chat-history-second` is an IndexedDB database that the Claude for M365 add-in uses on a device where the browser couldn't create `claude-chat-history`, the usual database for conversations. It holds the same kind of contents, meaning conversation transcripts and the files kept with them, and has the same scope: one user, one organization, and one Office app. On such a device, both databases can then hold conversations.